While reviewing a pull request, a junior developer notices that two services at her company format prompts for Claude differently. One passes the text directly, and the other wraps it in a list of objects. She asks whether one of them is wrong.

Neither is. In the Messages API, including the `params` of a Message Batches API request, each message's `content` may be a single string or an array of content blocks, where every block has a specific `type`. A string is shorthand for an array containing one block of type `"text"`. These two messages are equivalent:

```json
{"role": "user", "content": "Hello, Claude"}
```

```json
{"role": "user", "content": [{"type": "text", "text": "Hello, Claude"}]}
```

For a single piece of text, both services send the same input, so the team can keep both styles or standardize on either one.